After an IT administrator recovers a Windows user's old Claude for M365 chats and skills, the pre-update Instructions (and Outlook's Writing style) are still missing and must be re-entered by the user. Anything entered in settings since the Microsoft 365 update is untouched. The split comes from where the add-in keeps data: settings live in the browser's local storage, which the recovery leaves alone, while the earlier-store restore swaps only the IndexedDB databases that hold chat history, uploaded skills, and the add-in's other databases.